Lena, a research engineer, recreates her throwaway test machines often. On each fresh one, Claude Code stops at a confirmation dialog before entering the mode that runs everything without asking, although her laptop hasn't shown that dialog since the first time.

That mode is `bypassPermissions`, and the key behind the difference is `skipDangerousModePermissionPrompt`. When Lena accepted the dialog once on her laptop, Claude Code wrote `true` to this key in her user settings. A new machine has no such entry, so she can add it to `~/.claude/settings.json` when she provisions one:

```json
{
  "skipDangerousModePermissionPrompt": true
}
```

With it set, Claude Code skips the confirmation dialog before a session enters `bypassPermissions` mode, whether the mode comes from the `--dangerously-skip-permissions` flag or from `defaultMode: "bypassPermissions"`. An untrusted repository can't skip the dialog on her behalf.